Review and approval of a trial's protocol, informed consent documents and recruitment materials must come from an appropriate Institutional Review Board (IRB) or Ethics Committee (EC) registered with the Office for Human Research Protections (OHRP), and each engaged institution has to provide those documents for that purpose. Every such institution also needs a Federal-Wide Assurance (FWA), issued by OHRP, that is current. These two requirements are stated in the Statement of Compliance guidance of the clinical-trial-protocol skill in Anthropic's anthropics/healthcare repository.